**Surely the results only need the winners? Our Claude API latency search ended with two picks, and the losing setups feel like clutter.**

The losing setups stay in. In a measured latency search, where many changes to a Claude API workload are compared on an eval, the results part of the report shows every configuration. A configuration is one combination of model, effort and thinking, the three settings that the search sweeps together.

You can choose the format: either a plot or a table is acceptable, provided that it covers all of them. Your two picks, the best at no more than today's cost and the best within the cost limit, are still handed over beside their ties and the baseline. Other configurations can stay at one pass, marked indicative.